Luis works an IT help desk, and four tickets about failed Claude Code installs land in his queue. Each quotes a different message, so he is about to treat them as four separate problems:

* `curl: (35) TLS connect error`
* `schannel: next InitializeSecurityContext failed`
* `Could not create SSL/TLS secure channel`, from PowerShell
* `Could not establish trust relationship for the SSL/TLS secure channel`, also from PowerShell

All four report one failure: the TLS handshake, the step in which the computer and the server set up an encrypted connection, did not succeed. Luis can work the tickets as a group. The fixes to go through are updating the system CA certificates, enabling TLS 1.2 in Windows PowerShell 5.1, and checking for a proxy or firewall that interferes. Errors naming `CRYPT_E_NO_REVOCATION_CHECK` or `CRYPT_E_REVOCATION_OFFLINE` call for a different fix, a workaround for blocked revocation checks on Windows.